**Wildcard `allow` and the send tools**

A `toolPolicy` `allow` for `"*"`, or for a wildcard such as `outlook_*`, resolves to `ask` for the send tools of the local Microsoft 365 connector in Claude Desktop 18.57950.1 or later. The send tools are the eight that send or forward mail, create or update events, and post in Teams. With the policy below, each call to `outlook_send_mail` still needs approval.

```json
{
  "toolPolicy": {
    "outlook_*": "allow"
  }
}
```